"Just build it" is an acceptable answer from a law student who does not want to describe the rest of their week while setting up a study schedule. The plan still gets built, but it carries a warning in `confidence_flags` that the stated weekly hours are only assumed to be sustainable and that the plan should be revisited at the end of week 2 if adherence is low. Claude is given this instruction for a declined life-context check by the `study-plan` skill in the Law Student plugin of Anthropic's claude-for-legal repository.